A reviewer wants to show a new contributor the difference between a strong opening and a weak one, and abstract advice has not worked. The cookbook-audit style guide in the anthropics/claude-cookbooks repository offers a pair of examples. The good introduction starts on a concrete pain: GitHub Actions workflows fail for dozens of reasons, and manually triaging the failures wastes hours of senior engineer time every week. Only then does it present an AI observability agent as the solution. The bad introduction begins, "In this notebook we will build a research agent," and lists SDK mechanics such as using the `query()` function and setting up a `ClaudeSDKClient`. The contrast follows the guide's rule that an author may lead with a problem or a value, but not with the machinery. The reviewer shares both examples side by side.